Aisha has just inherited an unfamiliar repository. For this afternoon only, she wants Claude to look around before changing anything, and she doesn't want to edit her settings and then remember to undo the edit.

Claude Code's `--permission-mode` flag sets the permission mode, meaning what Claude may do without asking, for the single session being started. Plan mode suits exploring a codebase before changing it:

```bash
claude --permission-mode plan
```

If she would rather answer permission prompts herself, she starts in Manual mode, whose config value is `default`:

```bash
claude --permission-mode default
```

For a new terminal session, the flag takes priority over `permissions.defaultMode` in a settings file and over the built-in default. The same `--permission-mode` flag also works with `-p`, so her non-interactive runs can pick a mode the same way.